**Subscribe first, speak second: starting a Managed Agents turn in Rust**

Two calls begin a turn in a Claude Managed Agents (beta) session, and their order matters. A Rust client that posts its task and only then starts listening does not receive on the stream whatever the session emitted in between, since a newly opened stream has no earlier events in it. The listening call, `events.stream(&session.id).await?`, goes ahead of `BetaManagedAgentsEventParams::user_message("...")`.

```rust
use anthropic::types::beta::sessions::events::{
    BetaManagedAgentsEventParams as UserEvent, EventSendParams,
};

let events = client.beta().sessions().events();
let mut stream = events.stream(&session.id).await?; // step 1
let task = UserEvent::user_message("Write a script that prints the first 20 primes");
let params = EventSendParams::builder().session_id(&session.id).events([task]).build();
events.send(params).await?; // step 2
```